The Usage tab of Claude Code analytics reports five organization-level metrics, and its data refreshes daily:

- **Lines of code accepted**: the total lines the team has accepted from Claude Code suggestions.
- **Suggestion accept rate**: the percentage of Claude Code suggestions that the team accepts.
- **Activity trends**: a daily view of active users and sessions over time.
- **Lines accepted over time**: accepted code lines broken down by day.
- **Top commands**: the Claude Code commands that the organization uses most often.